**`computer_20251124` on Claude Fable 5.2**

`computer_20251124` is the earlier computer use tool type. On Claude Fable 5.2, a `tools` entry of that type returns a 400 error on every platform other than Amazon Bedrock. Its replacement is the `computer_toolset_20260801` toolset, declared without a `name` and without display dimensions:

```json
{"type": "computer_toolset_20260801"}
```

Two more steps complete the change: stop sending the computer use beta header, and update the agent loop so that it works with the toolset.